Round four of tuning a wine shop's pairing assistant, built on the Claude API, ends with a three-line chat message: what ran, the score, what comes next. The developer wants more than that for a team review and wonders where the rest went.

Eval hill-climbing, the workflow reached through the `/claude-api hillclimb` command that improves a Claude-powered app against a fixed eval, keeps chat brief on purpose. One concise update per round is enough, and it is focused on outcomes: what was run, the score, the next thing to try, and a path or link to open. The detail goes into two files, `report.html` and `narrative.md`.

For the review, the developer opens those two files. Internal bookkeeping, such as which step is under way or which files are being written, stays out of the chat unless the developer asks for it.